Seeing `custom`, `mcp` or `reload_plugins` on a success result in the TypeScript Agent SDK tells you what kind of command finished the turn outside the agent loop. The value `custom` stands for a command you defined yourself. The value `mcp` covers both the built-in `/mcp` and commands provided by an MCP server. A value such as `reload_plugins` is a name, here `/reload-plugins`, folded to lowercase letters and underscores. All of these come from `local_command` on `SDKResultMessage`, available in Agent SDK v0.3.268 or later.